A zero is what switches off the deletion of idle sessions' `/workspace` files in a Kubernetes deployment of self-hosted Claude Managed Agents. During a rollback, an operator with several environments goes through the sandbox values files of the new release and records the existing retention values before overwriting anything. Then each old file and each new file that contains the setting gets `0`. The key in question, which governs this idle cleanup, is `dispatcher.retentionDays`.